Why would an agent container's CloudWatch log stream stay empty despite OpenTelemetry (OTEL) configuration? One candidate is the ADOT sidecar, which may pass along traces and metrics but not Python logs. Another is a missing setting, since `OTEL_LOGS_EXPORTER=otlp` may be needed for log export and is unset by default. A further candidate is an entrypoint that launches Python without `opentelemetry-instrument`, leaving logging auto-instrumentation inactive. These three hypotheses, listed as possibilities rather than proven causes, come from LEARNINGS.md in the archived repository anthropics/riv2025-long-horizon-coding-agent-demo.